The payroll-prep skill, in Anthropic's small-business plugin (repository anthropics/knowledge-work-plugins), prepares a payroll run for a business owner to approve. It forbids Claude from guessing three things: a punch (a clock-in or clock-out time), a pay rate, or a worker's classification. When hours are unknown, Claude reports them as unknown and names the person and the date. The skill also bars silent corrections of anomalies, including ones whose fix looks obvious. Its stated reason is that the owner may know something Claude does not.